**Q: We already have severity levels and an incident commander rotation. I'm guessing the On-Call Kit leaves those alone rather than replacing them?**

Your guess is right. Anthropic's On-Call Kit is deliberately not an incident-management framework. Severity levels, incident command and stakeholder communications stay part of your team's existing process, and the kit plugs into that process: its policy file, `ONCALL.md`, links to yours. The kit never runs an incident, and it never talks to stakeholders beyond the channel. Your commanders and whoever handles stakeholder updates carry on with those jobs under the process you already have.